**Are small images passed to Claude completely untouched?**

*I assumed an 800×600 image goes through as is, since it's well inside the limits. A coworker says a border gets added around it. Who's right?*

Each of you has part of it. An 800×600 image fits both resolution tiers and is not resized, but Claude pads every image, resized or not, up to the next multiple of 28 px. The padding goes on the bottom and right edges only, so it is not a border all the way around. Your image becomes 812×616, and a scan resized to 924×1307 becomes 924×1316. Claude perceives the padded version, yet the added strip is empty and your content fills only the un-padded region. Use the un-padded size whenever you normalize or rescale coordinates.